The **Automatically import earlier third-party sessions** switch in the Enterprise Admin Console, which makes Claude Desktop copy users' earlier work into the organization, has no single default. Its default follows the inference provider that the console gives the user. It is off for Claude Platform on AWS, Claude Models on Google Cloud (Anthropic managed), and Microsoft Foundry. It is on for any other provider. With those three providers, users begin with an empty history until an admin turns the switch on.